An `except anthropic.BadRequestError` clause belongs around each `user.custom_tool_result` send in a Python client that follows Claude Managed Agents (beta) dynamic workflow runs. The server may return a 400 when it archived the calling thread (a context-isolated event stream in which one agent works) before the answer came in. The clause prints `error.message`, and the loop moves on to the next event:

```python
try:
    client.beta.sessions.events.send(session.id, events=[{
        "type": "user.custom_tool_result",
        "custom_tool_use_id": event.id,
        "content": [{"type": "text", "text": result}],
    }])
except anthropic.BadRequestError as error:
    print(f"Answer to {event.name} refused: {error.message}")
```